**I want my app to show a regular Zoom meeting, with the normal Zoom look and controls. I assumed the Video SDK was the one for that. Right?**

No, that is the job of the Meeting SDK. The Video SDK 5-Minute Preflight Runbook, part of the partner-built Zoom plugin in Anthropic's `knowledge-work-plugins` repository, makes product choice its first check. It says the Zoom Video SDK is for custom video experiences and sessions that you design yourself, not the Zoom Meeting UI. If you expect native Zoom meeting UI behavior, or want to embed a Zoom-native meeting experience, the runbook tells you to use the Meeting SDK instead. It repeats the rule later as an SDK selection guardrail.